Ingrid, an IT administrator, gets a ticket from a sales rep who installed the company's expense plugin on claude.ai and reports that Claude can't reach the finance system. A developer on the same team says it loaded for him in his terminal.

Both reports match how Claude plugins handle a remote MCP server, the server listed by URL in the plugin's `.mcp.json` file. On claude.ai and in Cowork, the entry appears under **Connectors** on the plugin's page. Each user adds or connects it there and signs in through the server's OAuth flow. Claude Code, which the developer uses, loads the server with the plugin.

Ingrid tells the rep to open the plugin's page, find the expenses entry under **Connectors**, connect it, and complete the sign-in. The step is per user, so she adds it to the onboarding notes for claude.ai and Cowork.